**Q: I'm new to the Claude API and keep seeing "prefix check" mentioned for Claude Fable 5.2. What does it compare? Only the last message?**

It looks at far more than the last message. The prefix check tests whether anything that comes before a thinking block has changed since the model produced that block. Three parts of the request fall under it:

- the `system` prompt
- the `tools`
- every earlier message

So rewording the system prompt midway, altering a tool definition, or editing an old message each changes the prefix of the thinking blocks that come later. On Claude Fable 5.2 and Claude Mythos 5.2, a request that fails this check gets a 400 error.